Slack is the integration that the `legal-builder-hub` plugin (anthropics/claude-for-legal) can use, and its job is to carry new-skill and update notifications. It is optional. The plugin's core features, which are browse, install, QA and update, work with file access alone. When Slack isn't connected, update notifications still appear, but only the next time the user runs `/legal-builder-hub:registry-browser` or `/legal-builder-hub:auto-updater`. Connecting Slack makes those notifications real-time instead.